The beta Claude Code Managed Settings API defines five error codes. Four use HTTP status 400: `cmek_feature_unsupported`, `rbac_group_order_limit_exceeded`, `settings_document_limit_exceeded` and `settings_history_limit_exceeded`. The fifth, `rbac_group_managed_settings_not_found`, uses HTTP status 404. Every one of them has a `details` object of a matching type that repeats the `error_code`. A `BetaCMEKFeatureUnsupportedErrorDetails` object, for example, looks like this:

```json
{"error_code": "cmek_feature_unsupported"}
```